**Q: I'm not a lead or a maintainer. Can I sit in on the MCP group that works on skills, and when does it meet?**

Yes. The Skills Over MCP Working Group defines how agent skills (rich, structured instructions for agent workflows) are discovered, distributed and consumed through the Model Context Protocol (MCP). Its regular meeting, the Working Session, is open to all participants. The session takes place weekly on Tuesdays and lasts 60 minutes. The group spends that hour on technical discussion, pattern evaluation and proposal review. The default start time is 9:00 AM Pacific, although a session may occasionally be scheduled earlier to better accommodate non-US time zones. Meetings are published at meet.modelcontextprotocol.io.